An administrator of a third-party (3P) Claude Desktop deployment who manages settings through MDM or a local configuration file received three more usable keys on 2026-08-04. Delivery from a bootstrap server continued to work for them. The keys that version 1.25927.0 opened up in this way were `deploymentDisplayName`, `deploymentDisplaySubtitle`, and `claudeAiImport`.